`allowed_domains` is a list on a web tool's `configs` entry in the Claude Managed Agents agent toolset, used with `web_search` and `web_fetch`. When a job needs the web and its environment has `limited` (deny-by-default) networking, the needed sites go into this list and also into the environment's `allowed_hosts`. Entering them in `allowed_hosts` has a side effect: the sandbox container can reach those hosts too. The alternative tool setting, `blocked_domains`, shuts some sites out.